# Configuration review: protecting a key folder in Claude Desktop Code sessions

**Proposed change.** An administrator wants to keep Claude away from `/srv/keys` in Code sessions and proposes three edits to the Claude Desktop configuration:

1. Add `Read(//srv/keys/**)` to `disabledBuiltinTools`.
2. Turn on `blockReadsOutsideWorkingDirectories`, which limits reads outside the session's folder and the allowed roots.
3. Add a plugin's install folder to `allowedWorkspaceFolders`, the list of allowed roots.

**Comment on edit 1.** Writing the full path is correct. The rule applies to Claude's file tools, but it covers shell commands only in part. Where the sandbox that Claude Desktop turns on is running, a folder listed by its full path is hidden. Anywhere else, such as a Windows device, where Claude Code doesn't sandbox shell commands, some commands read a denied file with no prompt.

**Comment on edit 2.** The key needs Claude Desktop 1.46388.1 or later and Claude Code v2.1.257 or later, and users can loosen it. Their own Claude Code settings can re-open any path, as far as the entire home folder, through `sandbox.filesystem.allowRead` for shell commands or `permissions.additionalDirectories` for file tools and shell commands together. A settings file that git tracks in a repository has no such power. Two Claude Code policy keys can weaken the block as well.

**Comment on edit 3.** Remove it. `allowedWorkspaceFolders` is meant for the folders that Claude works in, and a plugin's folder holds hooks and commands that Claude Code runs.

**Requested change.** A `Read(…)` rule, the read block, and the sandbox are each unsuitable as the only protection. If the contents of `/srv/keys` must stay secret, keep them where the user's OS account can't read them.